`managed-agents-onboard` is the `claude-api` skill subcommand in Claude Code that scaffolds a new agent for Claude Managed Agents (beta), Anthropic's hosted surface for server-managed stateful agents.

```text
/claude-api managed-agents-onboard
```

It runs an interview that walks through the mental model of Agent configs versus Sessions: an agent is created once, and a session is created for every run. The skill also templates an agent config, configures environments and tools, sets up the session loop, and emits runnable code for your language.